After a one-line config change to `claude-opus-5-6`, a veterinary clinic's appointment assistant stopped answering. Every call to the Claude Messages API came back with a 400 error, although the same requests had worked on the previous model an hour earlier.

This is a known outcome of swapping only the model ID. Requests that work on the current model can return a 400 error on Claude Opus 5.6, because the model has its own request rules. Among them:

* Meet the model's data retention requirement.
* Omit `thinking` or set its type to `"adaptive"`.
* Use the `tool_choice` type `auto` (the default) or `none`.
* Omit `temperature`, `top_p`, and `top_k`.
* Don't end `messages` with a prefilled assistant turn.
* Keep earlier turns unchanged when sending thinking blocks back.

The developer should compare the assistant's requests with these rules and work through the migration checklist for the model it started from.